In Resumable Messages (beta, Claude API), the resuming request that continues a stopped turn has parts that must stay fixed: the beta headers, the user profile, the complete blocks, and every field outside the short list of changeable ones such as `max_tokens` and `stream`. The latest `container` ID is an exception to this rule. So are the changes documented for using Resumable Messages with other features, and those documented for refusals and fallback with Resumable Messages.